**If last night's data has no breakdown diagnoses in it, I assume the report can say there were no safety issues?**

That assumption is mistaken. In Anthropic's Claude for Manufacturing plugin, the `daily-production-report` skill holds that having no diagnosis records at all is not a clear safety status. When the data drop holds none, it tells Claude to write this line once, after the lockout lines:

*"Safety status: not assessed (no breakdown diagnosis records in this drop)"*

The wording "no safety issues" is never used. The skill applies the same caution elsewhere: Claude is told never to read an empty maintenance export or an empty quality export as meaning that nothing is open.